**Line-by-line reading: the `ask` branch of a custom tool loop**

In Claude Managed Agents (beta), a custom tool runs in your system, and each `agent.custom_tool_use` event carries an `evaluated_permission`. The value `ask` means the call needs approval first. This Python fragment comes from a stream loop that matches only custom tool events. `approved_by_user` and `call_tool` are your own functions.

```python
case "ask":
    approved = approved_by_user(event.name, event.input)
    client.beta.sessions.events.send(
        session.id,
        events=[{
            "type": "user.tool_confirmation",
            "tool_use_id": event.id,
            "result": "allow" if approved else "deny",
        }],
    )
    if approved:
        client.beta.sessions.events.send(
            session.id,
            events=[{
                "type": "user.custom_tool_result",
                "custom_tool_use_id": event.id,
                "content": [{"type": "text", "text": call_tool(event.name, event.input)}],
            }],
        )
```

*The prompt.* While a person is deciding, the call can close, for instance because of an interrupt or because a different client denied it. Nothing later in the fragment checks for that, so an approval still leads to `call_tool`.

*The first send.* Custom tools have no confirmation event of their own and use the standard `user.tool_confirmation`. The event's ID goes in `tool_use_id`, and `result` takes `"allow"` or `"deny"`. Java writes the ID field as `toolUseId`, PHP as `toolUseID`, and C# and Go as `ToolUseID`, with `Result` capitalized in those last two.

*The second send.* Allowing the call grants permission but produces no output. The client has to execute the tool and report back with `user.custom_tool_result`. Java and PHP developers branch on `evaluatedPermission`, and C# and Go developers on `EvaluatedPermission`.

*What the surrounding loop omits.* Confirmation requests from built-in and MCP tools go unanswered, and a dropped stream or a restart is not handled. For production code in Python, TypeScript, or Go, consider the SDK's tool runners, which take care of reconnecting. The other route is to implement reconnection yourself.